**Staging and production sandboxes live in different namespaces. What do I edit in the teardown commands for each one when upgrading self-hosted Claude Managed Agents on Kubernetes?**

Only the namespace after `-n`. Run the same three commands for each environment, in this order:

```bash
kubectl -n cma scale deployment cma-dispatcher --replicas=0
kubectl -n cma wait --for=delete pod -l anthropic.com/role=dispatcher \
  --field-selector=status.phase=Running --timeout=2m
kubectl -n cma delete pod -l anthropic.com/role=sandbox
```

The first command scales the dispatcher, which manages sandboxes, to zero. The second waits up to 2 minutes for its running pods to go away, and the third ends the sandbox pods. Start once no session is running, and keep your server up throughout so that sandboxes don't lose unsaved memory store files.